The training coordinator at a logistics firm has noticed that staff use "AI" for everything from route forecasts to email drafting. She has been patching together her own glossary from scattered articles, and she would prefer a ready lesson with clear goals she can copy into the onboarding plan.

The "Generative AI fundamentals" lesson in Claude Academy's AI Fluency Framework Foundations course fits this need. It sets two learning goals. By the end, learners should be able to define generative AI and how it differs from other AI types, and to recognize the key characteristics and technological foundations of generative AI.

The first goal addresses her staff's blurred vocabulary directly, because generative AI creates new content rather than just analyzing what already exists. She can assign the lesson and list both goals as the expected outcomes.